# When something is missing: a field guide for Claude Code cloud sessions

Cloud sessions run Claude Code on cloud infrastructure. Three things can seem to vanish when you use them, and each has its own cause.

## Claude Code itself

The page may state "Claude Code isn't available on your account". The seat you hold in the selected organization does not cover Claude Code. Members of more than one organization can use **Switch organization** on that same page. Everyone else should ask an Owner of the organization for a seat that includes Claude Code.

## The `/web-setup` command

This command, which connects GitHub using your GitHub CLI token, can be hidden in the Claude Code CLI. The signs are `No commands match "/web-setup"` in the command menu, `Unknown command: /web-setup` on submission, or a reply that it's unavailable. Authentication through an API key or a third-party provider is the usual reason. Three steps address it: remove whichever credential takes priority over a `/login` sign-in, restart Claude Code, and run `/login` with your claude.ai account. Organization settings can hide the command too, including the Quick setup toggle on Team and Enterprise plans.

## The panel beside the chat

This panel holds the **Changes** card, where you open the diff and create a pull request. To bring it back, click **Activity panel** or **Show session rail** in the session's title bar. If the title bar shows neither, go to its **⋯** menu, select **View options** or **More > View options**, and pick **Show session rail** there.